To go through unknown or overdue filings one at a time, a user of Anthropic's corporate-legal plugin passes `--sweep` (Mode 3c). A full health audit needs `--audit` (Mode 4), and a CSV or table comes from `--export` (Mode 5). Upcoming deadlines and overdue items appear with `--report` (Mode 2). Status changes use `--update`, either manually (Mode 3a) or from an upload with `--from-report` (Mode 3b). Building the tracker from the entity table (Mode 1) happens with `--init` or when no flag is given. These routes all belong to the entity-compliance skill.